**Q: How do I ask users for settings when they install my MCPB package, and what does each setting need?**

Use the `user_config` block of the manifest. MCPB packages a local stdio MCP server for installation, and in schema v0.4 every entry in `user_config` defines one install-time setting. Three properties are required on each entry. `type` is one of `"string"`, `"number"`, `"boolean"`, `"directory"` or `"file"`. `title` is the label on the form, and `description` is the help text shown under the input.

```json
"user_config": {
  "rootDir": {
    "type": "directory",
    "title": "Root directory",
    "description": "Directory to expose to the server."
  }
}
```

The key, `rootDir` in this example, is what the launch configuration later references as `${user_config.rootDir}`.